The naming pattern of the Anthropic C# SDK is the starting point for a Claude API type whose exact name is unknown. Beta types in `Anthropic.Models.Beta.Messages` show the pattern: `BetaMessage`, `BetaTool*`, and `BetaUserMessageParam` as the counterpart of `UserMessageParam`. The efficient workflow is to write `Program.cs` with a name that fits the pattern, compile, and correct the name from what the compiler reports. Running reflection or inspecting XML docs before writing any code costs more time than this write-and-fix cycle.